Seven tools make up the set that Claude receives for working with biomedical citations and the PubMed Central full-text archive. Three have names that begin with "get": `get_article_metadata`, `get_full_text_article` and `get_copyright_status`. The remaining four are `search_articles`, `find_related_articles`, `lookup_article_by_citation` and `convert_article_ids`. Together they form the tool list of the PubMed connector in the Claude marketplace.